**Adaptive thinking on Google-managed Claude models**

Adaptive thinking lets Claude judge, request by request, whether reasoning is needed and how long it should run, with no token budget set by the developer. On Claude Models on Google Cloud (Google managed), it is available through the Messages API for 17 models:

- Claude Fable 5.2, 5.1 and 5
- Claude Mythos 5.2, 5.1 and 5
- Claude Opus 5.6, 5.5, 5, 4.8, 4.7 and 4.6
- Claude Sonnet 5.6, 5.5, 5 and 4.6
- Claude Haiku 5.5

For a model on which it is off by default, set `thinking` to `{"type": "adaptive"}`.